**Porting our self-hosted Claude Managed Agents sandbox image from Alpine to Ubuntu. What value does `TERMINFO` take now?**

Whichever directory holds `d/dumb` in your new base. That file is the terminal description that the worker's `bash` reads, and `TERMINFO` must name the directory containing it. Alpine with `bash` installed uses `/etc/terminfo`. On another base, such as Debian or Ubuntu, it's either `/lib/terminfo` or `/usr/share/terminfo`, so look in the image to see which.

Write the same path in two places. If the file is under `/lib/terminfo`, the Dockerfile lines become:

```dockerfile
ENV INPUTRC=/etc/inputrc TERMINFO=/lib/terminfo HISTFILE=/dev/null
RUN test -r /lib/terminfo/d/dumb
```

The `RUN test` line stops the build when the file is missing. Both lines stay ahead of any `USER` line.